**Tracing answers back to an article held as text**

An article that exists as a string rather than a PDF can still be cited by Claude. An application using Claude on Google Cloud's Vertex AI passes the text in a document block, names it, and turns tracking on, as in this Python structure:

```python
{
    "type": "document",
    "source": {
        "type": "text",
        "media_type": "text/plain",
        "data": article_text,
    },
    "title": "earth article",
    "citations": { "enabled": True }
}
```

This works because the citations feature is not limited to PDF files.